When Claude Code's `/ship` command leaves a pull request unopened on GitHub, the words it printed decide the next step. If you work on GitHub Enterprise and need to sign the GitHub CLI in to your server, run `gh auth login --hostname HOST` in your shell; that is the answer to a message containing `doesn't show a sign-in there`. Pushing the branch and creating the pull request by hand is the answer when the message instead contains `can't tell that the remote`.